**Q: I got a `TaskCanceledException` halfway through a Managed Agents turn in C#. I assume the request died, so I should just send my prompt again?**

No, leave the message alone. With Claude Managed Agents, a beta feature reached through `client.Beta` in the C# SDK, the event stream for a session can end or throw before the agent's turn is over. `TaskCanceledException` is what you see when the stream stalls. The right response is to reconnect: open a new event stream for the same session, check the session's status and event history, and carry on from there. Handle the quiet case too, where the stream simply ends without an exception before the turn has finished. In both cases you reconnect and do not send the user message a second time.